**Q: For S3-backed External Storage, does the Anthropic Terraform provider give me the plain bucket name with no `s3://` in front? That's what I'm expecting.**

It does. In the `anthropic_beta_external_storages` data source, each item's `provider_config` has two nested blocks, `aws` and `gcp`, and the `aws` block carries the AWS bucket details. It holds three read-only strings:

- `account_id`, the 12-digit ID of the AWS account that owns the bucket
- `bucket_name`, the bucket's name without `s3://`
- `region`, the bucket's AWS region

So `provider_config.aws.bucket_name` is the bare name, and you would add `s3://` yourself if you need that form. Note that `account_id` is a String even though it consists of digits.